**Exercise: which tokens does each rule accept?**

Anthropic's Workload Identity Federation lets a SPIFFE workload exchange a JWT-SVID (a signed token whose `sub` is its SPIFFE ID and whose `aud` names the intended recipient) for Claude API access. The `match` block of a federation rule decides which tokens qualify. Consider three tokens from the trust domain `prod.example.com`.

| Token | `sub` path | `aud` |
|---|---|---|
| A | `/ns/inference/sa/worker` | `https://api.anthropic.com` |
| B | `/ns/inference/sa/worker` | an unrelated relying party |
| C | `/ns/batch/sa/runner` | `https://api.anthropic.com` |

**Rule 1**

```json
{ "subject_prefix": "spiffe://prod.example.com/*" }
```

All three match. The wildcard covers the whole trust domain, and with no `audience` matcher the rule also takes B, which the worker requested for a different service.

**Rule 2**

```json
{
  "subject_prefix": "spiffe://prod.example.com/ns/inference/*",
  "audience": "https://api.anthropic.com"
}
```

Only A matches. So would a token with that audience from any other workload registered under `inference`.

**Rule 3**

```json
{
  "subject_prefix": "spiffe://prod.example.com/ns/inference/sa/worker",
  "audience": "https://api.anthropic.com"
}
```

A matches again, and the rule is now pinned to a single workload because it holds the full SPIFFE ID with no trailing `*`.

**Follow-up: how should C get access?** Create another rule and another Anthropic service account for the `batch` namespace. Widening Rule 2 is the wrong route.

**Follow-up: what must the workload do?** It has to request the audience that the rule requires. Configure spiffe-helper, the tool that keeps the JWT-SVID in a file, or the direct Workload API call with `https://api.anthropic.com`. Set `audience` on every rule, and choose the narrowest `subject_prefix` that fits the use case.